**Avoiding stale cache breakpoints in an agent loop**

To keep old prompt cache breakpoints from lingering in a conversation, build each Claude API request from a copy of the history and mark only the copy. In the Python below, index `0` is the first user turn, `len(messages) - 1` is the newest, and each gets its final content block wrapped by the notebook helper `cached()`.

```python
messages = list(history)
for k in {0, len(messages) - 1}:
    *before, last = messages[k]["content"]
    messages[k] = {"role": "user", "content": [*before, cached(last)]}
```

The system prompt is cached separately with `system = [cached({"type": "text", "text": prompt})]`. This pattern comes from `run_task()` in the Claude Cookbook's latency optimization guide.